A request to compare positions on liability caps across the last five vendor matters requires reading several matter folders. In the claude-for-legal regulatory-legal plugin, the matter-workspace skill allows that kind of reading when two things hold: the user has explicitly asked for it, and a flag in the practice-level CLAUDE.md is `on`. Absent an explicit ask, skills still load just the active matter by default, flag on or not. The flag in question is `Cross-matter context:`.